**When to discard `structured_output` in the Claude Agent SDK**

An API error or a refusal on the final model request is an example of a case where a Claude Agent SDK run's structured data should be ignored. The result message might show the `success` subtype and might contain a `structured_output` value, yet that value should not be passed to your application. The field that flags this condition is the result's `is_error`, which is `true` on such results. A TypeScript guard includes `!msg.is_error`, and the Python equivalent is `not message.is_error`.